The Git workflow of Claude Cookbooks (anthropics/claude-cookbooks) has two conventions. Branches are named with the pattern `<username>/<feature-description>`. Commit messages follow the conventional commits format, where a type such as `feat`, `fix`, `docs` or `style` opens the message, with a scope in parentheses in three of the four patterns that the repository's CLAUDE.md gives:

```
feat(scope): add new feature
fix(scope): fix bug
docs(scope): update documentation
style: lint/format
```